**Q: Which Grasp tools let Claude build or change a table?**

Five tools in the Grasp connector, which brings private-market data into Claude, are named for making or modifying tables:

- `grasp_create_table`
- `grasp_import_table`
- `grasp_compose_table`
- `grasp_update_table`
- `grasp_add_research_column`

Going by their names, the first three produce a table by creating, importing or composing it. `grasp_update_table` changes one that already exists, and `grasp_add_research_column` adds a research column. For context, Grasp's Claude marketplace listing describes building target, buyer and transaction lists and refining them with structured research as part of its deal research workflow.